**Resumable Messages: an application-side limit per turn**

Resumable Messages, the Claude API beta behind the `resumption-2026-10-08` header, let one assistant turn pause many times, with a later request continuing after each pause. Every resuming request counts the turn's earlier output as input, which adds cost, and the API bills each request that it serves, retries included. An application should therefore pick its own limit for the turn and stop resuming when it gets there, even if another token is available.